# Worked example: auditing a mouse sleep-deprivation study

In a Claude Academy example, a researcher working in Claude.ai uploads a manuscript and its data files and asks Claude to rerun every analysis. The paper is "Effects of Chronic Sleep Deprivation on Spatial Memory and Anxiety-like Behavior in C57BL/6 Mice."

**The request for a record.** The researcher asks for an Excel audit workbook that documents the verification: one sheet per analysis with the calculations laid out step by step, and a summary sheet of issues. The request also specifies professional formatting, frozen headers, filtered columns and notes that explain each finding.

**The tally.** Claude's reply opened with a count of 31 statistical claims checked. Of these, 22 verified correctly, 3 were minor discrepancies and 6 required attention.

**The critical issues.** Each came with a reason to care. Among them:

| Finding | Paper | Data | Claude's explanation |
|---|---|---|---|
| Control group size | n=12 | n=11 | Affects power and validity of all control comparisons |
| Corticosterone test | unpaired t-test, 0.003 | paired test, p<0.001 | The effect is stronger than reported |
| Target quadrant time | p=0.004 | p=0.0001 | Exact p-values matter for meta-analyses |
| Day 5 latency | p=0.02 | p=0.026 | Same concern |

Claude also noted that the methods text named unpaired tests even though the corticosterone values were baseline and final samples from the same mice, which pointed to unclear writing or a misunderstanding of the analysis.

**A next step.** Findings like these can go back to the authors in a constructive form. The researcher can write: "Turn these statistical problems into helpful reviewer comments that are clear about what needs correcting but encouraging about how to fix it."